Marisol runs a small hiking-guide business and has built an MCP server that gives Claude her trail data. When clients ask which routes start near a certain town, Claude can only reply with lists of names and coordinates, and people paste the numbers into another app to see where anything is.

An MCP App suits this problem. It is interactive UI, such as an interactive chart or map, that an MCP server renders inside a Claude conversation. Marisol's existing server would supply the interface, so her clients would look at a map right where they asked the question.

To build one in JavaScript, she installs the MCP Apps SDK (`@modelcontextprotocol/ext-apps`), registers a resource with a `ui://` URI that contains the HTML, and points her trail tool at it through the tool's `_meta.ui.resourceUri` field. Seeing the map render requires hosting the server where Claude can reach it.